A help desk lead notices that one plugin never appears on new laptops by itself, though staff can install it by hand. The plugin lives in its own git repository, and the catalog that lists it names no commit.

In Claude Desktop on 3P (third-party), that catalog is a plugin marketplace, a `marketplace.json` file listing Claude plugins. For a plugin listed from another git repository, automatic installation depends on the marketplace. If the organization's git marketplace has a credential and no pin, a plugin without `sha` installs at its newest commit. In other marketplaces, including Anthropic's, the plugin installs automatically only when its `source` has a full commit SHA in `sha`. Her marketplace has no credential, so it falls in the second group. Adding the full commit SHA meets the condition, and users can still install the plugin themselves in the meantime.